When a Claude API error quotes two effort levels, a new one and the one "in effect before it", the request tried a per-message effort change with thinking turned off through `"disabled"` or `"between_tools"`. A developer has two ways forward. Removing the change keeps the earlier level and lets thinking stay off. Using adaptive thinking, by dropping the `thinking` field or sending `{"type": "adaptive"}`, also resolves it. This 400 `invalid_request_error` is recognizable by the words "effort cannot change when thinking is disabled on this model".